`checkout` is the attribute of a GitHub repository resource that records what to check out, as exposed by the Anthropic Terraform provider's `anthropic_beta_deployments` data source. It has two nested forms, both read-only:

```
items.resources.github_repository.checkout.branch.name
items.resources.github_repository.checkout.commit.sha
```

In the `branch` form, `name` is a string giving the branch name to check out. In the `commit` form, `sha` is a string giving the full commit SHA to check out.